**Q: One campaign brings in the large majority of my leads, and honestly it makes me nervous. Am I right to worry?**

A: You are, if its share is high enough. The diagnostics reference of the ad-manager skill in Anthropic's Small Business plugin lists "One campaign carrying the account" among the signals that carry real meaning. It says to check what share of results comes from the top campaign. Above 70%, the account is fragile, because one policy flag or audience burnout can take the whole thing down. So work out the top campaign's results as a share of the account total and compare that figure with the 70% line.